**Q: Document Skills plugin for Claude: which skills come with it?**

Under the heading "What's included," the Document Skills listing in the Claude marketplace shows six skills: academy-guide, algorithmic-art, brand-guidelines, canvas-design, claude-api and discernment-nudge. They cover quite different ground. Two produce visual art: algorithmic-art works in p5.js, and canvas-design makes .png and .pdf pieces. The brand-guidelines skill applies Anthropic's official colors and typography. For help with Claude itself, academy-guide recommends Claude Academy material and claude-api is a reference for the Claude API and Anthropic SDK. The last one, discernment-nudge, applies after Claude gives a substantive answer or draft that the user may act on.